**Q: Inherited a repo where the Claude tool type is `code_execution_20250522`. What is that, and is it current?**

That is an older version of the Claude API's code execution tool, and it supports Python only. It is not one of the three current versions, which are `code_execution_20250825`, `code_execution_20260120` and `code_execution_20260521`.

The current line starts with Bash commands and file operations in `code_execution_20250825`. `code_execution_20260120` and later add REPL state persistence and programmatic tool calling, except on Claude Haiku 4.5, where those two features aren't available.

Anthropic documents an upgrade path for migrating from `code_execution_20250522` to the latest tool version, so follow that for your repo. Older tool versions aren't guaranteed to stay compatible with newer models, which matters if you plan to update the model too.